**Same Claude model, different route and price**

Two Amazon Bedrock requests can call an identical Claude model and still be routed differently. Compare these IDs for Claude Sonnet 5.5:

```text
global.anthropic.claude-sonnet-5-5
eu.anthropic.claude-sonnet-5-5
```

Only the text before the first period changes, and AWS uses it to decide where the request goes. It influences pricing too. This leading text is the inference profile prefix, one of `global`, `us`, `eu`, `jp` or `au`, and the routing it controls is cross-region inference (CRIS). Check that the model supports a prefix before using it, because some Claude models take only a subset.